**Since Claude Code snapshots my files automatically, can I stop bothering with Git on this project?**

Keep Git. Claude Code's checkpoints, the restore points you reach with `/rewind`, are designed for quick, session-level recovery and don't replace version control. Continue using version control for commits, branches, permanent long-term history and collaboration.

The limits show why. Claude Code keeps file snapshots for the 100 most recent checkpoints in a session, and it deletes a session's snapshots by default about 30 days after the session last saved one. Some changes aren't restored at all, such as changes to files that only Bash commands modified, and version control is how you revert those.